**Consensus in Claude: can I filter down to RCTs and meta-analyses?**

Yes. The Consensus connector for Claude can narrow results by study design, and its marketplace listing gives randomized controlled trials, meta-analyses, and systematic reviews as examples of such designs. Study design is one of four ways to narrow a search. The other three are publication year, human studies, and field of study. As an example, you might ask Claude for systematic reviews on a health question, or ask it to limit the results of a search to studies published in a particular year.